An accountant's script at a furniture retailer labels last month's Claude spend with claude.ai project names. Its author is unsure whether a November lookup should stop at the 30th or run to the first of December.

Project names come from two Claude Enterprise Analytics API endpoints: Get Chat Project Usage, for IDs that begin with `claude_proj_`, and Get Project Usage, for IDs that begin with `chan_`. Each accepts a `starting_date` and an `ending_date`. The end is exclusive, so the day it names falls outside the range. All of November 2026 is therefore requested as:

```
starting_date=2026-11-01
ending_date=2026-12-01
```

An `ending_date` of November 30 would drop the month's last day. These parameter names differ from those in the Usage and Cost Analytics API cost request by project (beta, for Claude Enterprise organizations with access to project tags), which uses `starting_at` and `ending_at` with timestamps such as `2026-11-01T00:00:00Z`.